# Choosing an OAuth form for a remote MCP server in Claude Desktop on 3P

In Claude Desktop on 3P (third-party), an `http` or `sse` entry in `managedMcpServers` handles sign-in through its `oauth` setting. The app can register a client by itself, use a client ID that you own, or use an Anthropic-hosted client identity. This guide compares the ways to write the first two.

| Situation | What to write |
| - | - |
| Automatic (dynamic client) registration is enough | `"oauth": true`, or the equivalent `{"mode": "dcr"}` with no other member |
| Automatic registration with scopes you pick | An object limited to `scope`, `appendOfflineAccess` and `additionalRedirectReferrerHosts` |
| The provider requires a client that you register | **Bring your own client**, with `clientId` from your identity provider's app registration |
| The provider also requires the secret | Add `clientSecret` and `authorizationServer` |

**Bring your own client** corresponds to `oauth.mode` `byo`, and `mode` may be omitted.

One mistake removes the server entirely. Without `clientId`, only the three members in the second row are permitted, and the app registers a client automatically. Combine a missing `clientId` with any other bring-your-own member, such as `clientSecret`, and the app drops the entry.

When a secret is needed, decide where it comes from. The Admin Console stores only a Google Desktop-app secret (GOCSPX-…) in `oauth.clientSecret`. For other secrets, use `oauth.clientSecretHelper`, a script that prints the secret. If both fields are set, the helper takes priority.